Maintainers of Model Context Protocol (MCP) SDKs do not see a surprise regression in tier status when someone merges a new conformance check for an already `Final` SEP. The check enters the conformance repository's main branch, yet tier percentages reflect it only after a later tiering assessment moves to a newer release. The suite can therefore evolve continuously while the target holds still between tiering waves. SEP-2484, created 2026-03-27, achieves this by running SEP-1730 assessments against a pinned conformance release version.